On Monday, an IT administrator named Grace gets a complaint. The style rules that Claude Code follows were updated on Friday. One team has the new rules and the other teams are still on the old ones. The company hosts its own plugin marketplace.

The rules are a skill, a folder with a `SKILL.md` file of instructions for Claude, and how an update arrives depends on how the skill was distributed. The lucky team keeps its copy in the repo at `.claude/skills/<name>/`, and engineers get the new version of a repo skill when they pull the repo.

Everyone else receives the skill through a plugin, where two things are needed: someone releases a new version of the plugin, and an admin turns on auto-update. Auto-update is off by default for a marketplace you host, so Grace confirms that a new version was released and then switches it on.